**When Claude Desktop sends `desktop_local_policy_check_failed`**

`desktop_local_policy_check_failed` goes to the collector when Claude Desktop first finds that a limit from the organization's policy is missing from the device's Claude Code managed settings. It is sent once for Code sessions and once for sessions in the Claude tab. Claude Desktop sends it again in three cases: other limits are missing later, a limit is missing after a restart of Claude Desktop, or a limit is missing after the check had passed.